"Maximizing the value of your Claude Code sessions," an article by Lydia Hallie dated August 14, 2026, does not tell users to avoid switching models or effort levels altogether. It distinguishes cheap moments from expensive ones. The start of a session, or the point right after `/clear`, is a cheap time to switch. The middle of a long conversation is an expensive time, because a change of model or effort level makes Claude Code prefill the whole conversation again at full price instead of reading it from the prompt cache.